**String-matching citations: allowed or wasteful?**

*My document Q&A bot on Claude Managed Agents quotes its sources. I'd like my server to test whether the quotes are real and bounce bad answers back. Is that the kind of re-checking I should avoid?*

That check is fine, because it calls no model. For an agent in Claude Managed Agents (beta) that answers one question at a time, the costly pattern is a second pass by another agent, another session or another model call, since each pass multiplies the cost of every answer. A test in your own code, such as confirming that each cited quote appears word for word in the cited document, is acceptable.

You can also return a failing answer to the agent. Send it to the same session that produced it, and limit this to a few times at most.